Consider a team planning a customer support tool on the Claude API. One engineer lists the features the tool cannot work without. Another estimates how long a user can wait for a reply. A third adds up what can be spent while building the tool and what can be spent once it is live. Between them they have covered the three criteria for choosing a Claude model: capabilities, speed, and cost, with cost counting both development and production usage.